**Q: We've been running on Claude Platform on AWS for a while. Who do I talk to about not having prompts stored, and is there a HIPAA option as well?**

The arrangement you're describing is zero data retention (ZDR), under which prompts and responses aren't stored at rest after the API response returns, except where needed to comply with law or combat misuse. On Claude Platform on AWS it is available on request, and the person to contact to enable it is your Anthropic account representative.

There is a HIPAA option too. Claude Platform on AWS offers HIPAA readiness, subject to the requirements documented for that platform. It is a distinct arrangement: data can be retained under safeguards for protected health information, and it covers a different feature set than ZDR does.